**Our engineers keep asking for Claude to file tickets for them. When does it make sense to allow that in Claude Enterprise, and how do we get there?**

That request points to write access phased in with sign-off. It fits when a group's workflow clearly needs Claude writing into the connected system, such as filing tickets or updating pages, and the group's risk owner is comfortable with it. The risk owner is the person who accepts the data risk.

Even then, the group does not begin with write access. Your engineers would start read-only on the ticket tracker connector, like everyone else. They get write access once the need has shown itself in their work and the risk owner has signed off.